**The Admin API in Python: organization info and members**

The Admin API manages an Anthropic organization itself and does not send messages. In the Python SDK (releases from August 26, 2026 on), its operations hang off `client.beta.organization`. The simplest call returns information about the organization:

```python
org = client.beta.organization.retrieve()
```

Members are handled by the `users` sub-resource. Listing them returns an iterator, and each item carries an `id`, an `email` and a `role`:

```python
for user in client.beta.organization.users.list(limit=10):
    print(f"{user.id}: {user.email} ({user.role})")
```

The argument `limit=10` is easy to misread. The iterator requests further pages by itself, so 10 is the size of each page and does not cap the total. An organization with 45 members prints 45 lines from this loop.

Once a member's ID is known, two calls act on that person. The first assigns a different organization role, and the second takes the member out of the organization:

```python
client.beta.organization.users.update("user_...", role="developer")
client.beta.organization.users.remove("user_...")
```

Developers who work in another SDK language can carry these patterns across, because every Admin API operation keeps the same shape and only the accessor style changes. Listing members is `client.beta.organization.users.list({ limit: 10 })` in TypeScript, `client.beta.organization.users.list(limit: 10)` in Ruby, and `client.beta().organization().users().list(params)` in Java.